An immunologist needs a pure population of one rare kind of cell, and no existing protocol separates it out. Without those cells, the biological question he set out to answer is stalled.

The Adversity Response Planning skill in Anthropic's Bio-Research plugin uses this case, a cell type that can't be isolated, to show what it means by upgrading a project rather than merely repairing it. The fix is to develop a new isolation method. The upgrade is to make that method work for a whole class of cell types. The result, in the skill's account, is a better project in the form of a technology paper, plus the original biology.

For the immunologist, that means widening the target of the method he has to build anyway, from his one cell type to the class it belongs to.